One handler at a school district's IT office reviews everything Claude is about to do, and its author wonders why some requests lack the teacher's original question.

Those requests are tool call frames from Inference hooks (Claude Enterprise only). A tool call frame differs from the prompt frame, which carries the conversation transcript, in three ways. Its `type` is `"tool_call"`. Each `tool_use` block has a `tool_info` object saying who runs or provides the tool. And `messages` holds only the `assistant` message Claude just produced: any `text` blocks plus one `tool_use` block per listed call, in the order the model produced them. The prompt frame sent before that model call already carried the earlier conversation.

The protocol may later add earlier messages in front, so read the last entry. In Python, with `frame` as the parsed body:

```python
if frame["type"] == "tool_call":
    latest = frame["messages"][-1]
    calls = [b for b in latest["content"] if b["type"] == "tool_use"]
```